For a school-timetabling tool, a developer keeps a streaming connection open per agent run just to learn when the agent is waiting on an administrator. He wants a small route that Anthropic calls instead, and asks what that route should do.

Claude Managed Agents webhooks fit, and the handler has three steps. It switches on `data.type`, fetches the resource by the ID field named for it (such as `data.session_id`), and returns any 2xx status to acknowledge. The fetch is needed because payloads hold only the event type and resource IDs. With the Python SDK and Flask:

```python
@app.route("/webhook", methods=["POST"])
def webhook():
    try:
        event = client.beta.webhooks.unwrap(
            request.get_data(as_text=True),
            headers=dict(request.headers),
        )
    except Exception:
        return "invalid signature", 400

    data = event.data
    match data.type:
        case "session.status_idled":
            session = client.beta.sessions.retrieve(data.session_id)
            notify_admin(session)

    return "", 204
```

`unwrap()` verifies the signature and needs the raw body. Retries repeat an event, so production code should also skip any `event.id` it has already seen.